`Fallbacks` on a `client.Beta.Messages` request in the Anthropic C# SDK accepts an array form, in which the developer names the models that may re-serve a refused request. The list has to be wrapped in `new(...)`, since a bare `[...]` does not compile on the request.

```csharp
Fallbacks = new([new("claude-opus-4-8")]),
Betas = ["server-side-fallback-2026-07-01"],
```

The beta string is identical to the one used by the `"default"` form, and the platform scope matches too: both are documented only for the Claude API and Claude Models on Google Cloud (Anthropic managed).